**Questions and answers on Kai's design and its use of Claude**

These answers draw on the claude.com case study of Kai, a cybersecurity startup, and on statements by its co-founder and CTO, Damiano Bolzoni.

*Did Kai add AI to existing security tools?*
No. Its founding bet was that defending against AI-enabled attacks required collapsing and replacing the fragmented stack of security tools. Bolzoni's reasoning: "When the foundation is fragmented, AI makes fragments faster. It does not close the gaps between them." He also noted that Kai was conceived and built when Claude and frontier models already existed.

*Is Claude used as a chatbot?*
Bolzoni said Kai implemented Claude, and LLMs in general, as a fully autonomous system instead. In his account, this let Kai apply LLMs to sensitive and complex workflows while retaining control, auditability, and reliability.

*Does the model receive raw security data directly?*
It does not. A harness, meaning a layer of deterministic algorithms, first ingests, cleanses, deduplicates, validates, and chunks the data. Claude then analyzes inconsistent findings and extracts insights from unstructured data.

*Which models are involved?*
Kai routes work across Claude Sonnet and Opus models according to which best suits the task. Specific versions are not named in the case study.

*Why did Kai pick Claude?*
The team tested models side by side on representative Continuous Threat Exposure Management (CTEM) tasks; CTEM covers identifying, prioritizing, validating, and remediating exposures. Six things were measured: extraction accuracy, schema compliance, hallucination rate, latency, cost, and required human cleanup. Bolzoni said, "What stood out about Claude was its consistency," adding that its analysis, depth, and instruction-following held up across the volume and variety of customer inputs.